Two levels of FedRAMP, the certification for cloud services, appear among the ways to reach Claude. Moderate is supported by Amazon Bedrock in the AWS US East/West regions. High is the level that Anthropic lists for three options: Google Vertex with Assured Workloads, Amazon Bedrock in AWS GovCloud, and Anthropic's own product, Claude for Government.